**What are the rules for building the array of backup models? I'm writing a validator for our config.**

For a `fallbacks` list in the Claude API's server-side fallback beta (`server-side-fallback-2026-07-01` or `server-side-fallback-2026-06-01`), check four things:

1. The count is 1 to 3. Anything outside that range gets a 400 error.
2. Every model is among the permitted fallback models of the requested model.
3. No entry matches the requested model.
4. No two entries match each other.

Checks 3 and 4 apply after aliases resolve, so two different strings that point to one model count as duplicates. At run time, the entries are tried in the order you wrote them. Each gets one attempt before the next entry runs, so put your preferred model first.